Calling Claude Opus 5.6 from TypeScript takes a client object and one awaited Messages API call. The call receives an object with `model`, `max_tokens` and `messages`, and Claude's answer is found on the result's `content` property.

```typescript
import Anthropic from "@anthropic-ai/sdk";

const client = new Anthropic();
const reply = await client.messages.create({
  model: "claude-opus-5-6",
  max_tokens: 1024,
  messages: [{ role: "user", content: "Write a short welcome email" }]
});
console.log(reply.content);
```

Running `npm install @anthropic-ai/sdk` provides the library used here, the Anthropic TypeScript SDK.